**Edits to a scan project's threat model in the activity feed**

A change to a Claude Security scan project's threat model, or to another of its knowledge documents, leaves a record in the Claude Compliance API activity feed (`GET /v1/compliance/activities`). That record shows who made the change in `actor`, which document changed in `memory_id` (a value like "mem_..."), and the surrounding project and workspace in `scan_project_id` and `workspace_id`. An optional `memory_version_id` can be present as well. The object is named `ClaudeSecurityKnowledgeDocumentUpdated`, with the type `claude_security_knowledge_document_updated`.